A freelance consultant advises two brands on their standing in AI answers. She has an AthenaHQ login for one brand's organization only, and she wants to know how she would sign in from Claude and whether doing so would let her view the second brand's websites too.

For sign-in, the AthenaHQ plugin for Claude accepts either of two methods: AthenaHQ OAuth or an API key. AthenaHQ is a platform for measuring and improving how brands appear across AI answer engines, and the plugin lets authorized users analyze visibility and manage their workspace from Claude. As for the second brand, access is limited to the organization and websites available to the authenticated AthenaHQ account. Her reach in Claude therefore depends on the AthenaHQ account she authenticates with, and websites that are unavailable to that account stay unavailable through the plugin.